Retiring a collection of agent notes in Claude Managed Agents does not have to mean losing the ability to inspect or remove them. After a memory store (public beta) stops accepting new sessions and new writes, the API still lets a developer look at its memories, delete individual ones, redact earlier versions of them, and finally delete the store entirely. The operation that retires a store while leaving reading and cleanup available is `archive`, and it is permanent.